**I use both the `quickdesign` CLI and the claude.ai connector. One MCP tool returns `403 forbidden`. My guess is that this is an account entitlement issue and that the CLI would treat me the same way. Correct?**

Yes, that matches the QuickDesign skill's MCP troubleshooting guide. It lists the likely cause of `403 forbidden` on a tool as the tool requiring a paid plan or a specific scope, meaning a permission granted to the token. Its explanation is that the user's account doesn't have the entitlement, "same as in the CLI". The skill describes the CLI and QuickDesign's remote MCP server at `https://app.quickdesign.io/api/mcp` as two paths into one backend, with the same identity and the same credit pool.